Consider an `idle` session in the Claude Managed Agents beta that has five tools and needs a sixth. The update must name all six, since whatever list is sent becomes the whole list. The safe routine is to `GET` the session, add the new entry and `POST` the result back. Keeping the toolset's `default_config` and `configs` and each custom tool's `permission_policy` matters, as their loss brings back the `always_allow` policy and the web tools. This full-replacement rule governs both the `tools` and `mcp_servers` arrays of `sessions.update()`.